**Q: The bracketed source tags make our feature risk assessment look cluttered. Can Claude merge or remove them before leadership reads it?**

The skill tells Claude not to. In the product-legal plugin of Anthropic's claude-for-legal repository, the feature-risk-assessment skill has Claude label each citation with its origin, using tags such as `[Westlaw]`, `[web search — verify]` and `[model knowledge — verify]`. Its instruction is never to strip or collapse those tags, because the decisionmaker needs to see which citations to verify first.

The tags set the order of checking. According to the skill, citations tagged `verify` carry higher fabrication risk than the others, so they should be checked first. Removing or merging the labels would hide which citations fall into that group.